On Windows, a background PowerShell command in Claude Code can survive into the session's next process, such as after you send the session to the background. This works because the PowerShell tool's commands go through a `cmd.exe` launcher by default. To have them started directly, set `CLAUDE_CODE_DISABLE_WINDOWS_SHELL_LAUNCHER` to `1` (available in v2.1.269 and later). The cost is that carry-over: backgrounded PowerShell commands then stop when the session's process exits. The variable has no bearing on Bash commands.

```batch
set CLAUDE_CODE_DISABLE_WINDOWS_SHELL_LAUNCHER=1
claude
```